A high school biology teacher is preparing a lesson on how energy moves through a food web. She already works through her lesson plans with Claude, and she wants a sketch-like diagram that she can interact with, without leaving the conversation to open a separate drawing program.

The Excalidraw plugin in the Claude marketplace fits this need. It is the official Excalidraw MCP app, described in its listing as an "MCP for creating interactive hand-drawn diagrams in Excalidraw". The app allows people to build interactive visual applications right in Claude, so the diagram work happens in the place where she is already planning.

To get it, she opens the Excalidraw page in the Claude marketplace, at claude.com/marketplace/plugins/excalidraw-app-demo, and selects "Add to Claude", which opens in a new tab. After that, she can ask Claude to create the food web as a hand-drawn style diagram using Excalidraw.